Picture two flawed cases in an eval of a Claude-based application. The first prompt dictates every step in order, so no decision remains for the model to make. The second depends on a particular output format, file name or deliverable that the prompt never mentions. These are opposite faults, and an audit of sampled cases should look for both. The recipe-style case is called over-specified, and the one with the missing requirement is called under-specified.